Four platforms carried the beta on December 17, 2026, and a fifth was still pending. Anthropic listed Amazon Bedrock, Claude on Google Cloud, Claude Platform on AWS and the Claude Platform as supported, and described Microsoft Foundry support as coming soon. The beta in question was Enterprise Frontier Safeguards (EFS), which lets companies building products on Claude offer zero data retention to their eligible customers.